Configuration is picked up at different moments in the anthropics/commerce-agents demos. Startup is when the API reads its environment variables, while the web apps take `NEXT_PUBLIC_` values at build time or as the dev server starts. One such value tells a web app where to send its requests. Its default is `http://localhost:<API_PORT>`, and `run_demo.py` points it at whichever port the API came up on. The variable, read in `<app>/lib/api.ts`, is `NEXT_PUBLIC_API_URL`.